**The connector already worked before I deployed a further Docker Compose install on our Claude Enterprise MCP tunnel, and it still works. So the new install is verified, correct?**

Not yet. A working connector isn't the pass condition for another install of an existing tunnel. The new install counts as verified only when its own `mcp-proxy` log (the log of the tunnel stack's proxy) shows `request completed` with status `200` or `202`.

Have a member ask Claude in claude.ai to use one of the connector's tools, then run this for the new install within 2 minutes:

```bash
docker compose logs --since 2m mcp-proxy | grep "request completed"
```

If this install's log lacks such a line, repeat the test until it shows one.